Generated HTML from a Claude app's eval case is shown in a sandboxed iframe that scrolls, while a PDF is handed to the browser's native viewer. Images and SVGs appear inline, JSON and plain text appear in a `<pre>`, and other files like docx or pptx are offered as download chips. Each can be collapsed with a Hide/Show toggle. This is the behavior of the claude-api skill's full viewer, `build-report.mjs`, not the lite report, and it is driven by the attachment's `kind`: `image`, `svg`, `html`, `pdf`, `json`, `text` or `file`.